A pair of tools beginning with `cb_entity`, namely `cb_entity_autocomplete` and `cb_entity_get`, sits alongside four tools with names of their own: `cb_knowledge_center`, `cb_metering_get_state`, `cb_reference` and `cb_search_query`. These six fall outside both the `cb_expert` group and the `cb_list` group. Anyone who sees these identifiers in an AI tool or agent is looking at tools from Crunchbase MCP, which Crunchbase offers through the Claude marketplace.